**My old trick was ending the message list with an assistant turn containing `{` so that Claude continues in JSON. After switching models, my C# app gets a 400. What broke?**

That technique is called prefilling: in the Anthropic C# SDK, it means placing a trailing `AssistantMessageParam` in the input. Prefill is not supported on Fable 5/5.1/5.2, Mythos 5/5.1/5.2, Opus 4.6+, Sonnet 4.6+ and Claude Haiku 5.5. A request to any of those models that ends with an assistant message returns a 400.

Remove the trailing `AssistantMessageParam` and use structured outputs, which you configure through `OutputConfig.Format` on the request. That feature is the replacement for prefill on these models, and it fits your goal of controlling the shape of the reply.